**Textbook passage: sorting model gateway failures by their pattern**

A self-hosted Claude Managed Agents server can send its model calls through a model gateway, an intermediary between the server and the model. Failures along that path follow one of two patterns, and each pattern has its own list of suspects.

In the first pattern, no turn succeeds, however short the reply would have been. The address configured for the gateway may be wrong, or the credential may be. The gateway may also be reachable but reject some portion of the request, which its own log reveals. The remedy for such a refusal is to bring the gateway into line with the model gateway requirements.

Refused streaming is another cause of total failure. A streamed call delivers the reply piece by piece as it is produced. If the gateway won't take such calls, every turn fails for as long as streaming stays on. Making the gateway accept them is the preferred fix, and disabling streaming is reserved for gateways that can't be changed.

In the second pattern, short replies arrive and long ones fail. When replies stream, the suspect is buffering, meaning that the gateway holds a reply back instead of passing it along. When replies don't stream, the suspect is a read timeout that is too short.

Telling those two cases apart requires knowing whether the server streams. One combination alone produces non-streamed replies: the `gateway` provider with its `streaming` setting off. A server on any other provider streams its replies.